**Where to find existing examples of a `PresentationExtension`**

A developer who wants to read an existing vertical UI component before writing one has seven to choose from in anthropics/commerce-agents, spread over three verticals. Travel has two in `examples/travel/api/`: `itinerary.py` and `occupancy.py`. Telecom also has two, `plan_matrix.py` and `plan_mix.py`, in `examples/telecom/api/`. Entertainment has the most, with three in `examples/entertainment/api/`: `venue_map.py`, `hold_view.py` and `event_pacing.py`. Together they are the repo's vertical presentation extensions.